`block_ms` and `drain` shape how the mid-level work poller reads the queue of a self-hosted Claude Managed Agents environment. Valid numbers for `block_ms` run from 1 through 999, so a value of 1000 is out of range; passing `None` makes polling non-blocking. The `drain` option stops the poller once the queue is empty. In the Python SDK:

```python
client.beta.environments.work.poller(
    environment_id=environment_id,
    environment_key=environment_key,
    block_ms=999,
    drain=True,
)
```